Using the web version of Word or Outlook instead of the desktop app does not move a Claude add-in conversation to the cloud family of the Compliance API. For Claude Enterprise organizations, Claude for Microsoft 365 sessions from either kind of app are local sessions, and their coverage is stable rather than beta. The app shows in the `product_surface` identifier: `office_agents/word`, `office_agents/outlook`, `office_agents/excel` or `office_agents/powerpoint`.